**Which stop reasons should end my streaming tool loop, and is hitting `max_tokens` on a normal answer an error?**

In the Claude TypeScript SDK's beta tool runner with `stream: true`, stop the loop whenever a turn's `stop_reason` is `refusal` or `schema_enforcement_failed`. A refusal can cut a tool call off mid-input, so that turn's tools should never run. The second value means the output never matched the schema.

```typescript
// inside: for await (const messageStream of runner)
const message = await messageStream.finalMessage();
if (message.stop_reason === "refusal") break;
if ((message.stop_reason as string) === "schema_enforcement_failed") {
  throw new Error("output never matched the schema");
}
```

A plain text answer that ends with `max_tokens` and has no tool call needs no special handling: the runner returns the truncated text as the final message. A `max_tokens` turn that does carry a tool call is different, and you should stop on it.